**Worked example: an email row in a canva-creator campaign**

Suppose a campaign run with canva-creator, a skill in Anthropic's small-business plugin, has an email row dated Jun 5. The skill directs Claude to write the whole email itself without Canva and to present it in this layout:

```
Subject: <subject line>
Preheader: <preheader text>

<body text>
```

**Subject.** The limit is 50 characters, and the line must be specific rather than clickbait. The skill's own comparison is that "Spring projects are booking up" beats "Don't miss out!" The preferred line is 30 characters long, well inside the limit.

**Preheader.** It can use up to 90 characters and should add to the subject instead of restating it.

**Body.** The target is 100-250 words of plain prose. An opening line earns the read, 1-2 paragraphs carry the substance, one clear call to action follows, and a sign-off closes the message. If the brief suggests several actions, the most important one becomes the only call to action. The tone markers are the same ones used for the social captions, because owners want an email that sounds like them and not like a templated newsletter. A phrase such as "see image above" is left out; an owner who wants visuals adds them in the email tool.

**Handoff.** In Stage 5 the campaign's social posts are staged in HubSpot, but this email is not. Its approved subject, preheader and body appear inline under the send date, ready to copy into HubSpot Marketing Email, Mailchimp, Gmail or M365.